# How to let one MCP tool return a large text result in Claude Code

Claude Code normally keeps a successful text result from an MCP (Model Context Protocol) tool in the conversation only up to 50,000 characters. A longer result is persisted to disk, and the conversation gets a file reference in its place. If you build an MCP server, you can raise that threshold for a single tool.

**1. Pick tools that really need it.** Good candidates produce output that is large by nature and still necessary, such as a database schema or a full file tree.

**2. Add the annotation.** Set `_meta["anthropic/maxResultSizeChars"]` in the tool's entry in your server's `tools/list` response. This entry raises the limit of a `get_schema` tool to 200,000 characters:

```json
{
  "name": "get_schema",
  "description": "Returns the full database schema",
  "_meta": {
    "anthropic/maxResultSizeChars": 200000
  }
}
```

**3. Stay within the ceiling.** Claude Code raises the tool's threshold to the value you annotate, up to a hard ceiling of 500,000 characters.

**4. Leave the environment variable alone.** `MAX_MCP_OUTPUT_TOKENS` is the variable with which Claude Code users adjust the maximum number of tokens in MCP output. For text content, your annotation takes effect independently of it, so the people who install your server don't have to raise the variable for the annotated tool.

**5. Remember the image exception.** A tool that returns image data remains subject to the `MAX_MCP_OUTPUT_TOKENS` token limit.